**Q: Windows, 3P deployment, no Git installed. Every tool call is blocked since updating Claude Desktop. Why?**

Suspect a failing `PreToolUse` hook. A breaking third-party (3P) change in v2.42304.0 (2026-10-15) made a failed hook block the tool call on Windows computers without Git for Windows when it sets none of `shell`, `args`, or `onFailure`. Such a hook runs in PowerShell, where Bash commands can fail, so one matching every tool can block everything. Plugin hooks count, as do hooks in Claude Code's `managed-settings.json` or Windows policy registry value.

Two fixes were given. Install Git for Windows in its default location, then quit and reopen Claude. Or put the program in `command` and its arguments in `args`, adding `"onFailure": "block"` if a failed hook should still block.